**Q: Our sales team just forwarded me an NDA from a brand-new prospect. I've got Anthropic's Legal Productivity Plugin installed, and I assumed every NDA still needs a full counsel review even after triage. Is that how it's meant to work?**

Not in the plugin's example workflow, which describes your situation exactly: sales sends a non-disclosure agreement from a new prospect, and counsel runs `/triage-nda` and pastes or uploads it. The result decides the next step. A GREEN NDA is approved directly and routed for signature. With YELLOW or RED, you address the flagged issues; YELLOW lists specific issues to review, and only RED calls for full counsel review. The plugin's disclaimer still applies: it does not provide legal advice, and conclusions should be verified with qualified legal professionals.